A law student interning at a medical device maker asks her supervisor a practical question: what happens if, two years after a contractor finishes, the company discovers it needs one more signature to complete the transfer of rights?

The contract term for that situation is a further assurances clause. As the `ip-clause-review` skill describes it, in Anthropic's claude-for-legal `ip-legal` plugin, the clause is the counterparty's agreement to sign whatever else is needed to perfect the IP assignment later. It is one of five items in the skill's assignment gap check, which runs first on employment, consulting, SOW and work-for-hire agreements.

If the clause is missing or weak, the skill tells Claude to flag it at the top of the review memo with a specific redline. Its severity table lists missing further assurances under 🟠 High: push strongly, and escalate if the other side won't move.